The LaunchDarkly plugin for Claude is used in three steps: install it, sign in to LaunchDarkly when prompted, and ask Claude for what is needed. Example requests in its marketplace listing include "Which flags are stale and safe to remove?" and "Roll out new-checkout to 10% of users in production." The skills can also be called directly in this form:

```
/launchdarkly:<skill-name>
```